**Q: I grouped chat project usage by RBAC group, added up the rows, and got more than our organization's total. Bug?**

That is expected. When Get Chat Project Usage (`GET /v1/organizations/analytics/apps/chat/projects`, the Claude API endpoint for Claude Enterprise organizations, `read:analytics` scope) is called with `group_by[]=rbac_group_id`, a user is attributed to each group they held at any time during a covered UTC day. Someone who belongs to two groups is attributed to both, and so is someone who moved from one group to another partway through the day.

The grouped rows therefore overlap instead of dividing users into exclusive buckets, and their sum can exceed org-level totals.